**Can I upgrade my main model to Claude Fable 5.2 and leave Claude Fable 5.1 as the advisor?**

That pairing fails with a 400 error. With the advisor tool, which is in beta, the executor is the model handling the request, and the advisor is the model giving it advice. The advisor must be at least as capable as the executor.

A Claude Fable 5.2 or Claude Mythos 5.2 executor therefore takes only two values for `model` in the advisor tool definition: `claude-fable-5-2` or `claude-mythos-5-2`. Claude Fable 5.1 and Claude Mythos 5.1 are both rejected as advisors.

Make the change in new conversations. Updating the advisor's `model` counts as an edit to `tools`, so sending earlier thinking blocks back afterward returns a 400 error unless `prefix_mismatch_behavior` is set to `"drop_block"`.